Real-time inventory and pricing for tours and activities, with destinations across Europe, the Americas and beyond, form the basis of one travel plugin for Claude, by the account of its marketplace listing. That listing names the supplier of the data as Civitatis and calls it one of the leading online marketplaces for tours and activities. The plugin carries the same name, Civitatis.